Autocomplete has been open for ten minutes while a developer on a car-park payment system hunts for something to fill in on the approval setting of her Claude helper. She expects a mode string or a list of tool names.

Nothing needs filling in. In the Anthropic Java SDK (2.63.0+), the Claude Managed Agents `auto` permission policy is built with an empty builder chain. It becomes the toolset's default by way of `permissionPolicy(...)` on the default-config builder:

```java
var toolset = BetaManagedAgentsAgentToolset20260401Params.builder()
    .defaultConfig(BetaManagedAgentsAgentToolsetDefaultConfigParams.builder()
        .permissionPolicy(BetaManagedAgentsAutoPolicy.builder().build())
        .build())
    .addConfig(BetaManagedAgentsWebFetchToolConfigParams.builder().enabled(false).build())
    .addConfig(BetaManagedAgentsWebSearchToolConfigParams.builder().enabled(false).build())
    .build();
```

With `auto` in place, a tool call can pause for approval, and the loop that streams session events answers it. Unwatched runs answer `deny`, and approving every paused call wholesale is never acceptable.